**Putting a new agent image in ECR**

Publishing a new agent image needs a login, a build and a push, each using the ECR URI that `make show-config` prints. The login pipes an ECR password into Docker:

```bash
aws ecr get-login-password --region us-east-1 --profile default | \
  docker login --username AWS --password-stdin <ECR_URI>
```

After that, `docker build --platform linux/arm64 -t <ECR_URI>:latest .` produces an ARM64 image and `docker push <ECR_URI>:latest` uploads it. These are the commands documented in CLAUDE.md for `riv2025-long-horizon-coding-agent-demo`, Anthropic's AWS re:Invent 2025 demo repository, which is no longer maintained.